**I reran last month's parent-organization total and got a different number. In between, one subsidiary joined and another left. Does membership matter?**

It does. With a `read:analytics` key created at the parent organization level, both endpoints of the beta Usage and Cost Analytics API sum usage or cost across the child organizations, meaning those linked under the parent. Membership is judged when you send the request, not during the dates you query. The newly joined child therefore contributes usage from before it joined, and the departed one contributes nothing, even for days when it was linked.

One more exclusion is invisible: child organizations with HIPAA readiness enabled are left out of the report, and nothing in the response says so.